**RainFocus and Its Connector for Claude**

RainFocus is event software. Its listing in the Claude marketplace on claude.com describes it as the enterprise platform for event marketing and management, and says that it powers large-scale conferences, trade shows, and field events. The same listing offers the RainFocus connector, which lets users manage attendees, sessions, exhibitors, and meetings for their RainFocus-powered events from Claude.

*How Claude reaches the data.* Three RainFocus names describe the connection. MCP Profiles is the AI agent connectivity layer through which Claude gets access to event data, and it is secured with OAuth. That layer is part of RainFocus Nexus. Its configuration takes place in the Integration Suite. Put together, the connector gives Claude access to RainFocus event data through MCP Profiles, which sits within Nexus and is configured through the Integration Suite.

*What Claude can see.* According to the listing, the connector lets Claude do five kinds of lookup and review:

1. Look up attendees and speakers.
2. Query session schedules and room assignments.
3. Check the capacity of sessions and rooms.
4. Monitor on-site check-in status.
5. Review exhibitor and booth records.

The listing states that all of this information comes live from the event, and that neither CSV exports nor manual API wiring is needed to get it. A trade show organizer who wants to know which room a session is assigned to, or how on-site check-in stands, can therefore put the question to Claude without exporting a file first.